A Usage and Cost Analytics API credential is what allows a Claude API cost profile to be measured from real token and cost reports. No single credential type serves everyone: the right one depends on the kind of organization and on the platform it uses. For an individual account, none exists. Anyone without access builds the profile another way, by reading the application's request-building code and estimating where the tokens go.